The Immersive Experiences guide is a use-case file in the Zoom plugin, a Claude plugin for planning, building and debugging Zoom integrations. The plugin sits in the `partner-built` folder of Anthropic's knowledge-work-plugins repository on GitHub, and the guide's path inside the plugin is `skills/general/use-cases/immersive-experiences.md`. Its subject is custom video layouts that replace the standard Zoom gallery view, built with the Zoom Layers API.